When a user of the Swagger Contract Testing plugin brings up can-i-deploy, provider verification, consumer-driven contracts, contract testing, Pact or PactFlow, one of the plugin's seven skills is intended to handle the request. The Claude marketplace listing presents that skill as the expert assistant for PactFlow and Pact contract testing, and gives its name as pactflow.